A colleague sent Oskar, a computer science student, a short script that is supposed to put the model name and git branch at the bottom of Claude Code. It is sitting in his downloads folder, and nothing has changed on screen.

The script is meant for the status line, a bar that runs a configured command and shows its output. Installing it takes three steps. First, Oskar saves it to a file such as `~/.claude/statusline.sh`; a Python or Node.js script gets `.py` or `.js` instead. Second, he makes it executable:

```bash
chmod +x ~/.claude/statusline.sh
```

Third, he adds the path to his Claude Code settings, here the user settings file `~/.claude/settings.json`:

```json
{
  "statusLine": {
    "type": "command",
    "command": "~/.claude/statusline.sh"
  }
}
```

Project settings can hold the `statusLine` field as well.